Before delivering its memo, the ip-clause-review skill in Anthropic's claude-for-legal ip-legal plugin runs through a quality checklist. One item confirms that the practice profile, the plugin's CLAUDE.md configuration file, was loaded and that the memo's jurisdiction note reflects what the profile contains. Another confirms that the assignment gap was checked first when the document is an employment, consulting, SOW (statement of work), or work-for-hire agreement.